**The scoring script I was handed saves no transcripts. Time to build my own runner?** It's for our Claude-powered contract summarizer, and I'd estimate two days of work.

Search the codebase before spending those days. Hill-climbing with `/claude-api hillclimb` (iterating on the app against a fixed eval) needs four items saved per case: the full transcript, `model`, `usage` (input, output and cache token counts) and the grade dict. The script you were given may not be the only entry point, and another runner or wrapper for the same eval could already persist all four. Building something new is the step to take only after that search turns up nothing suitable.